Picture a Mac user who keeps an App Attest app open all afternoon. Each Claude API access token lasts 1 hour, yet the developer wrote nothing to replace expired ones. Nor did the developer code the exchange that ran the first time the app used Claude on that device: a challenge from Anthropic, attestation through Apple's `DCAppAttestService`, then a token. On iOS and macOS alike, both jobs belong to Claude for Foundation Models, a beta Swift package that requires the OS 27 betas.